**The code reached its last line, yet the script isn't over**

A developer at a photo-book company reasons about cleanup in a Claude Managed Agents session with async tools, the beta feature on select models where the agent calls tools through short scripts run by Anthropic's servers. Suppose a script started an upload call, its code then completed, and the upload has no result yet. She assumes the script is finished.

It isn't. A script remains **open** until either of these holds:

- The server ends it.
- Its code has completed and none of its calls is open.

A call is open until it has a result, so the pending upload keeps the script open even though the code is done. Once the upload has its result and no other call is open, the script stops being open. The server can also end it before then.